On AWS's main website, the Amazon Bedrock pricing page lives at https://aws.amazon.com/bedrock/pricing/. Its use for a Claude developer is checking costs: it is a place to consult for what Claude costs on Bedrock's `bedrock-runtime` endpoint. That endpoint is the one that offers the `InvokeModel` and `Converse` APIs with AWS event-stream encoding.